**From cause to error type in the Zoom Video SDK for web**

Calling the same method twice duplicates an operation, and the Zoom plugin's Video SDK web error reference names the resulting error type `INVALID_OPERATION`. Network issues that leave the service unavailable correspond to `INTERNAL_ERROR`. A slow connection that makes a call time out corresponds to `OPERATION_TIMEOUT`. An attempt by someone who is not authorized, where the action needs a host or manager, is listed under `INSUFFICIENT_PRIVILEGES`.